No entrypoint appears in the sandbox image of the anthropics/claude-quickstarts NVIDIA OpenShell demo, because OpenShell would ignore it. The `Dockerfile` otherwise starts from `debian:12-slim` and supplies a non-root user, `/workspace`, the tools `rg`, `git`, `curl` and `jq`, and `ant` 2.0.0, fixed by `ARG ANT_VERSION` with a pinned SHA-256 check. That `ant` runs the worker, `ant beta:worker run`, so the agent must use the toolset it serves, `tools: [{type: agent_toolset_20260401}]`. The pin, along with the switches that disable `web_fetch` and `web_search`, is in `agents/openshell-demo.md`.